An 80% reduction in costs and a latency decrease of 10% or more were the technical benefits reported by a company that runs voice conversations on Claude. The company was Hume AI, and Anthropic's case study about it attributes both improvements to prompt caching. In the case study's headline metrics, the latency figure is given simply as a 10% decrease.